If every file gets an `allow` from your AI security server under Inference hooks (Claude Enterprise), even with **Failure handling** set to **Block the request**, the server may never have been updated for file frames, the verdict requests sent about files. That answer is normal for such a server, since the protocol instructs it to allow frame types it doesn't know. The way to avoid this is ordering: write the server's file frame rules before enabling the beta switch named **Check files**.